**Fields of a `generated_files` entry**

Each `generated_files` entry in the Compliance API's Get chat messages response describes one file that the assistant created via tool use. It has five fields:

- `id`: for example `claude_gen_file_abc123`. Treat the whole string as opaque, because the encoding may change without notice.
- `filename`: the display name.
- `md5`: a lowercase hex MD5 hash, null when no stored hash is available.
- `mime_type`: the MIME type when known, otherwise null.
- `size_bytes`: the size in bytes, null when the file has expired or its size is not recorded.